`ExpiresInSeconds` in the Anthropic C# SDK is not a guaranteed-deletion control. The property, set on `FileUploadParams` for a Claude Files API upload, determines when the file expires, and a message that references the expired file fails. Neither effect amounts to a guarantee that the data is deleted. Before relying on expiry for data handling, read Anthropic's documentation of File expiration for the Files API on platform.claude.com.